**Timing of a late result**

Late results, the `tool_result` blocks that follow an async call's first result on the Claude API, cannot be sent the instant they exist. Claude has to respond between any two results for the same call. If output becomes ready while a request is in flight, the application holds it for the message that comes after the response to that request. Adding an extra `user` message is no workaround: the API merges consecutive `user` messages, so the two results would still have no response between them.